Standards and spec compliance are the two axes along which code is checked in the review practice of one Claude marketplace plugin. Because the review covers both, the plugin's listing describes it as dual-axis code review. The plugin is Matt Pocock's Skills, and the skill that a developer invokes to get this review is:

```
/code-review
```